For database and resource work on an app that Claude is building, four tool names are relevant: `query_database`, `execute_sql`, `pull_database_schema` and `provision_resource`. These four are part of the tool list of Floot, a plugin in the Claude marketplace that builds and hosts websites and mobile apps using the user's own Claude subscription.